Retrying after a short delay is the remedy when an expected .xlsx or other deliverable is not yet listed for a Claude Managed Agents (beta) session. Output files can take a few seconds beyond the session's move to `idle` to become visible. Once an entry does show up, its upload is complete. The call to repeat is the Files API list request with `scope_id` set to the session ID, sent with the `managed-agents-2026-04-01` beta header.